Back from three days at a conference, an office administrator called Priya has ten minutes before her first meeting. Her real question is what people are waiting on her to do.

Anthropic's Enterprise Search plugin includes a digest skill, which summarizes recent activity across connected tools such as chat and email. The skill tells Claude that action items should always be listed first, because they are the most actionable part of a digest. Action items here means direct requests made to the user, tasks assigned or due soon, questions awaiting the user's response, and review requests.

In the skill's template they come ahead of decisions, project groups, mentions and document updates:

```
## Action Items (X items)
- [ ] [Action item 1] — from [person], [source] ([date])
```

Each line names who asked, in which tool, and when, so Priya meets her to-do list before anything else.